Session transcripts, artifacts, projects, files, and chats belonging to members of a Claude Enterprise organization are readable by one kind of audit key once the Compliance API has been enabled there. Anyone handing out an Enterprise Admin API key for an audit should know this before choosing scopes, because the scope that exposes this member content under that condition is `read:org_audit`.